An office manager at an architecture studio is the admin for the firm's Claude Team plan. She prefers that the studio's staff not get answers in card form, and she has heard that these answers now appear on phones as well. Her question is whether she has to find a separate control for mobile.

She does not need one. On Team plans, admins can turn off the quiz, translation, and link cards in the Claude iPhone and Android apps, and the control is the same setting that admins use for the cards on the web. The cards are a way for Claude to answer, like those on claude.ai. To switch them off for the mobile apps, she goes to that existing setting and turns the cards off there.